The "Zoom Phone Smart Embed CRM Integration" guide in the partner-built Zoom plugin for Claude (in Anthropic's knowledge-work-plugins repository) sets out a core architecture of five steps:

1. Authenticate users/admins with OAuth.
2. Embed Zoom Phone in the CRM side panel.
3. Capture Smart Embed events and correlate them to CRM records.
4. Fetch call history and call element details from the Phone APIs.
5. Store call outcomes, notes, and follow-up tasks.

These steps describe a CRM communication workflow that uses Zoom Phone Smart Embed alongside the Zoom Phone APIs.